**I've run sales ops for years, and the worst CRM notes are giant pasted email chains nobody reads. I assume the crm-autopilot skill summarizes instead of dumping the thread?**

Yes. The `crm-autopilot` skill in Anthropic's small-business plugin tells Claude not to write a full email thread as a HubSpot activity body, the text logged on an activity. Its reasoning is that activities exist for fast scanning, not as a transcript archive: a 12-message thread pasted in is useless, while a three-sentence summary of what was agreed is actionable. The summary should name the decisions, the numbers and the next step. The skill's model example is: "Sarah confirmed scope for Q2 expansion — 50 seats, USD 18K ACV, start date June 1. She'll send the signed SOW by Friday. No open questions."